A cook who swaps an ingredient, changes a doneness preference or works out of order does not have to start over, because Claude updates the plan in place. Unclear situations lead it to pause or ask, not guess. Throughout, it retains the recipe, earlier steps, elapsed time, the user's preferences and the latest events, and it uses vision and thermal data from the stove to adjust guidance. Anthropic's case study attributes this behavior to Claude as deployed in the Gambit Robotics cooking device.